**Q: On our Claude Code self-hosted runner, one read-only repo the git host rejects used to kill the whole session at startup. Is that still the case?**

It changed in Claude Code 2.1.274, dated September 17, 2026. Self-hosted runners began skipping a read-only repository that the git host refuses at the access check, instead of failing the session start.

Two conditions define the change: the repository is read-only, and the git host refuses it at the access check. In that situation the refusal no longer blocks startup, and the repository is skipped. If a session started but a read-only repository you expected is absent, a refusal from the git host at the access check is one cause to look into.